A trip-planning agent in Claude Managed Agents might learn halfway through a session that every later suggestion has to avoid overnight flights. A revised constraint like that should govern the current turn and each one after it, and so should a new persona or data fetched at runtime. The event designed for such lasting context, available on supported primary models, is `system.message`, whose content persists from the turn it accompanies onward.